**Can Claude grade its own answers?**

So I'm evaluating short stories for tone, and I always believed subjective things like that needed a human reader. A friend says you can have the model do it. Is that a real technique?

It is, and it's called model-based grading. The Claude Cookbook recipe "Building evals" (March 3, 2024), whose code uses `claude-opus-4-8`, says Claude is highly capable of grading itself and can grade a wide variety of tasks that might historically have required humans. Its two examples are analysis of tone in creative writing, which is your case, and accuracy in free-form question answering. To set it up, you write a grader prompt for Claude, meaning a prompt that directs Claude to do the scoring.